**Briefing: the calibration prep document**

*What it is.* Calibration prep is one of three outputs of the `performance-review` skill, alongside self-assessments and manager reviews. The skill sits in the human-resources plugin of Anthropic's GitHub repository anthropics/knowledge-work-plugins, at `human-resources/skills/performance-review/SKILL.md`, and produces review templates and help with structuring feedback. It is called with `/performance-review`, whose argument is an employee name or a review cycle. The calibration document gives a calibration group what it needs to discuss a manager's proposed ratings for a team.

*Its six sections.*

- **Team Overview** lists each employee's role, level, tenure, proposed rating and notes.
- **Rating Distribution** sets the team's count and percentage for each rating beside a Company Target column.
- **Calibration Discussion Points** names employees whose rating may need discussion. The template's examples are a borderline case, a first review at level and a recent role change.
- **Promotion Candidates** shows current and proposed level, justified by evidence of next-level performance.
- **Compensation Actions** records a promotion, equity refresh, market adjustment or retention action, with the reason.
- **Manager Notes** holds context the group should know, such as team changes, org shifts and project impacts.

*The targets.* The template's Company Target column reads as follows:

| Rating | Company Target |
|---|---|
| Exceeds Expectations | ~15-20% |
| Meets Expectations | ~60-70% |
| Below Expectations | ~10-15% |

These approximate ranges are the values printed in the template, and the team's own counts and percentages go in the columns next to them.